An apartment-hunting agent on Claude Opus 5.6 fetches listings, then gets a brief nudge for its next step. The developer reasoned that the final item in the request was the best place to mark for reuse, tagged the nudge, and hit a validation error.

The nudge is a turn-scoped system message (beta header `mid-conversation-system-clear-at-2026-08-21`), which clears at the next user message. Once cleared it never enters a prompt cache key, so a breakpoint there could not match, and the Messages API forbids `cache_control` on its blocks. The marker belongs on the final block of the user turn just before it, here the last `tool_result`:

```json
[
  { "role": "user", "content": [
    { "type": "tool_result", "tool_use_id": "toolu_01", "content": "...",
      "cache_control": { "type": "ephemeral" } }
  ] },
  { "role": "system", "clear_at": "next_user_message", "content": "Rank listings by commute time." }
]
```

Top-level automatic caching passes over turn-scoped messages when it chooses a breakpoint.